A retailer's product-catalog assistant runs Claude Sonnet 5.5 on Google Cloud Vertex AI. Its team has saved request bodies from several long chats and hopes to replay them through a ready-made script to learn where Claude's earlier reasoning gets discarded.

That script, the Python probe `drop_block_probe.py`, will not work here. It tests preserved thinking, the check that each `thinking` block returns with its system prompt, tools and earlier messages unchanged, but it is first-party only. It calls `/v1/messages` with `ANTHROPIC_API_KEY` or `ANTHROPIC_AUTH_TOKEN` and cannot replay captures taken on Vertex AI or Amazon Bedrock.

On those two platforms, the team runs the account's own client and reads `input_transformations` from its responses, looking for `thinking_dropped` entries. Platforms that offer the `thinking-binding-controls-2026-08-01` beta use the same name but take it differently, so the team confirms availability and usage in the platform's own documentation.